The top-level `traces` object in the Claude API's Retrieve a Telemetry Destination response has four fields. `content_mode` is a string, shown with the example value `"metadata_only"`. `enabled` is a boolean. The remaining two are `endpoint_url` and `max_content_bytes`. The object is part of the `TelemetryDestination` that describes an organization's OpenTelemetry destination.

```json
"traces": {
  "content_mode": "metadata_only",
  "enabled": true,
  "endpoint_url": "endpoint_url",
  "max_content_bytes": 0
}
```